Grammar compilation and caching come up in the Claude API in connection with schema enforcement. Take an application that parses every response and depends on each one matching a schema: the setting it reaches for is `output_config.format`. That setting enforces the schema, with a grammar being compiled and cached along the way, and the feature it belongs to is called Structured Outputs.